**Q: Finance wants predictable per-session spend, and our users idle unpredictably. Which Claude prompt cache duration gives a steadier bill?**

The 1-hour duration was much steadier in Anthropic's 20-issue triage job on Claude Sonnet 5, where a cache read was priced at $0.20 USD per million tokens. With pauses inserted before none, 5%, and 10% of turns, a session on the 1-hour setting cost $0.70, $0.70, and $0.71 USD. On the 5-minute setting, the same three cases cost $0.60, $0.69, and $0.99 USD.

Stability has a price when nobody idles: the 1-hour setting cost $0.10 more per session with no pauses. At 10% of turns paused, the 5-minute setting cost $0.28 more.